**Two subagents drafting at once, two preview connections**

Suppose two subagents in a Claude Managed Agents (beta) multiagent session are writing in parallel and you want to see both drafts take shape. One connection to the session-level stream can't do it, because a connection previews just the thread it reads and child-thread previews are never sent there. Open each subagent's session thread stream separately, at `/v1/sessions/{session_id}/threads/{thread_id}/stream`. On each connection, add the same parameter that enables previews on the session-level stream: `event_deltas[]`.